**Worked example: a week with the Bondery plugin**

This illustration follows an imagined user, Dana, who has added Bondery to Claude. Bondery's marketplace listing describes it as a personal relationship manager (PRM).

On Monday, Dana wants to know who to contact this week, which is the job of the reach-out skill. It is read only and returns two separate lists. The first holds overdue keep-in-touch contacts, and the second holds upcoming important-date reminders. A former colleague, Marco, is on the overdue list, so Dana arranges a call with him.

Shortly before Wednesday's call, Dana turns to the catch-up skill, which briefs the user on one person ahead of a meeting, a call or a catch-up. It reads Marco's identity, recent interactions, important dates, relationships, groups and tags. Like reach-out, it is read only.

After the call, Dana records the conversation with the remember skill, which can save a person, a conversation or a note. This step needs Full access. The skill searches before saving so that no duplicate lands in Bondery. Marco also mentioned his birthday, and Dana wants it stored. Because remember replaces important dates as a whole list, the list she saves should contain the birthday together with the dates already recorded for him that she wants to keep.